"It said it was resting, so why was I refused?" The question comes from a developer of a used-car price comparison tool. The cleanup code checks that the agent job is no longer busy, tries to remove it, and still receives an error.

Polling a Claude Managed Agents session with `client.beta.sessions.retrieve()` in the TypeScript SDK solves one problem: the short lag between the `session.status_idle` stream event and the queryable status. It does not account for workflow runs. While a workflow run is open on the session, `sessions.archive()` or `sessions.delete()` might return a 400 even though the status reads `idle`.

The car tool therefore needs a second precondition. Before either call, it asks the agent to stop its runs or waits until each run has ended. An archive that does succeed ends the open run, so success is not proof that the run had finished.